**The `status` field inside `programs.efs`**

`status`, at the top level of the `programs.efs` object on a Claude Platform user profile, gives a customer's Enterprise Frontier Safeguards (EFS) status. It takes one of three strings:

- `pending`
- `active`
- `rejected`

A platform that offers EFS reads it after retrieving the customer's profile with `GET /v1/user_profiles/{id}`. The full path is `programs.efs.status`, or `Programs.Efs.Status` in the C# and Go SDKs. An approved user profile shows `"status": "active"`.